Moving a codebase to a newer Claude model, including code that calls Claude on Amazon Bedrock's `bedrock-mantle` endpoint, is work that Claude Code can do. The developer states the goal in ordinary words, such as switching the project to the newest Opus model, and puts `/claude-api` at the front of the prompt given to Claude Code.

```text
/claude-api migrate this project to the latest Claude Opus model
```